A savings ceiling is an upper bound on what one cost lever could remove from a Claude API bill, computed from the portion of spend that the lever can affect. A cost review typically sizes four of them. The caching ceiling covers shared, byte-stable input. The batch ceiling covers standard-tier traffic that no one is waiting on. The input-hygiene ceiling covers reference material, tool schemas and oversized media. The effort/model ceiling covers the biggest spend concentrations. Levers that the target platform does not support are dropped before sizing.